Developer-level access is enough to register end customers on the Claude API. A person or service account with the developer role or above supplies either a Developer API key or a `workspace:developer`-scoped token. The Admin API key (`sk-ant-admin...`) that handles organization tasks such as members and invites is not the credential for this job, because customer registration belongs to a separate API: user profiles, served at `/v1/user_profiles`.